SDK middleware is code that runs around each request, and client-side fallback (beta) is built that way in the Claude SDKs. Its job is retrying refused requests on the next model in a list. Being middleware has a practical effect: the developer sets it one time on the client, it then covers all requests which that client sends through the beta Messages methods, and the application carries no retry logic.